To keep a skill lean, its step-by-step instructions can be moved out into one reference file per task. Company research is covered in `references/task1-company-research.md`, financial modeling in `references/task2-financial-modeling.md`, valuation methodology in `references/task3-valuation.md`, chart generation in `references/task4-chart-generation.md` and report writing in `references/task5-report-assembly.md`. These five files belong to initiating-coverage, the five-task equity research report skill in the equity-research plugin of Anthropic's financial-services repository.